**Fakechat: a local test chat for Claude Code**

Fakechat is a plugin listed in the Claude plugin marketplace on claude.com. It gives Claude Code a web chat that runs on localhost, the name a computer uses to refer to itself, so the chat is served from the user's own machine. The interface is styled after iMessage, which means it looks like a familiar messaging app.

The plugin's purpose is testing. Its marketplace listing calls it a "test surface" and describes it as a "Localhost web chat for testing the channel notification flow." A test surface is a place where a developer can exercise a feature and watch how it behaves. For Fakechat, the feature under test is the channel notification flow, and the web chat is where a developer tries it.

Three absences complete the description. The listing states them together: "No tokens, no access control, no third-party service." Two of these concern what the plugin depends on, since Fakechat uses no tokens and no outside service. The remaining one concerns what the plugin itself lacks. Access control is a mechanism that decides who is allowed to use something, and Fakechat includes no such mechanism. A developer who runs the plugin should therefore not expect it to restrict who uses the chat.